Mei, a data analyst at a nonprofit, is modeling a report on how staff asks for Claude integrations get settled. Her draft schema assumes that the "resolved by" value always has one shape, and she wants to check that before writing the parser.

The assumption does not hold. The Claude platform's beta Connector Requests API, which manages members' requests for directory connectors, defines `BetaConnectorRequestResolvedBy` as a union of two types:

```
BetaConnectorRequestResolvedBy = BetaConnectorUserActor or BetaConnectorAPIActor
```

A value of this type is either a `BetaConnectorUserActor` or a `BetaConnectorAPIActor`. Mei's parser needs a branch for each. Code written only for `BetaConnectorUserActor` would leave the `BetaConnectorAPIActor` case unhandled, so her schema should allow for both kinds of actor.